**`"tool_use"` and `"end_turn"`: two responses compared**

`stop_reason` in a Messages API response shows whose turn comes next. An example exchange in which `claude-opus-5-6` repairs `primes.py` with the Claude API text editor tool (`str_replace_based_edit_tool`) includes both of these values:

| `stop_reason` | Response content | Next move |
|---|---|---|
| `"tool_use"` | Text plus a `str_replace` request | The application makes the edit and returns the result |
| `"end_turn"` | Text only, explaining the fix | No tool request remains to be run |